Vylo, a product that records meetings and writes notes from them, can be connected to Claude. Once it is connected, according to its Claude marketplace listing, users can put questions to Claude about their own conversations. The listing names three kinds of question: what was said, what the user agreed to, and what the user still owes someone.